**Availability of Federated agent access in Claude Tag**

Federated agent access, the Claude Tag feature for connecting gateways, AWS roles, Google Cloud identities, and authorization servers, isn't available to organizations whose compliance configuration excludes it. Its item under **Claude Tag** in the left navigation is also hidden from channel managers and from admins whose Claude Tag permission covers specific channels only, because connecting a system needs full Claude Tag management permission. If an organization Owner or an admin with that full permission can't see the page either, the organization's compliance configuration excludes the feature.